An MCP response bigger than 8 MiB is always refused by a self-hosted Claude Managed Agents server, and no higher configured value lifts that ceiling. What an operator can change is how much of each tool result a session holds on to. With a value of `1024`, the lowest allowed, a session keeps 1,024 bytes of a result and the remainder is discarded. The setting for this is `mcp.max_result_bytes`, whose default of `8388608` equals the 8 MiB ceiling.